A hotel booking site sorts guest messages with the Claude API. The developer has already polished the prompt and added guardrails, yet accuracy has stalled, and more rewording isn't helping.

For complex ticket routing on Claude Platform, three strategies go beyond standard prompt engineering and guardrails. Each matches a different cause:

1. **Many categories.** With 20 or more intents (ticket categories), consider a taxonomic hierarchy, in which intents form a tree and a classifier runs at each level.
2. **Highly variable tickets.** Use a vector database to run similarity searches over a dataset of examples and retrieve the most relevant ones for each ticket.
3. **Expected edge cases.** Add explicit instructions or examples for implicit requests, dissatisfied customers, and messages that raise several issues.

The hotel developer can review the misrouted messages to see which cause applies, then adopt the matching strategy.